**My nightly Cowork task shows up in the Compliance API, but the Claude Code one doesn't. Bug?**

*Both are scheduled and both run in the cloud, so I'm puzzled.*

That's expected behavior. A Cowork scheduled run appears as a remote session owned by the same owner as the task, and the session's `scheduled_task_id` field points to the task whose run started it. Claude Code works differently: every run of a cloud scheduled task is a Claude Code cloud session, a kind that the session endpoints usually don't return. They can return such a run when it belongs to a project in the new projects experience, whose coverage is in beta. The `project_ids[]` filter is the relevant one for that case.